**Decision guide: what happens to unused Claude usage credits when your account changes**

Subscribers to Claude Pro, Max, or Ultra can buy usage credits, which pay for pay-as-you-go use once the plan's included limits are used up. The default rule is that these purchases are non-refundable. Whether an unspent balance is kept, lost, or refunded depends on the kind of change you make.

**You cancel the subscription.** No refund is issued. The balance remains on the account, but you can spend it only while a paid plan is active.

**You delete the account.** Whatever credits remain are forfeited, with no refund. Spend the balance first if you want any value from it.

**You move or close the account in one of four ways.** Credits bought directly from Anthropic are refunded in these cases:

- You upgrade to Team in place.
- You move your personal account to an organization, for example with Bring what you can.
- You close your personal account with Start fresh.
- The account closes at a domain claim deadline.

These refunds cover only credits purchased directly from Anthropic. Credits you have already used are never refunded.

**None of these cases applies.** The remaining exceptions are where local law requires a refund, or in cases of fraud.

For someone who simply wants to stop paying for Claude, canceling and deleting differ sharply. Canceling leaves the credits on the account, unusable without an active paid plan, while deleting gives them up entirely. Someone whose personal account is moving to an organization falls under the refund rule, provided the credits were bought directly from Anthropic.